**Q: I just installed binder-gauntlet from Anthropic's life-sciences repo on GitHub. When a binder design run is written up, what is the report supposed to look like?**

The binder-gauntlet skill includes a dossier template for reporting de novo miniprotein binder designs. The deliverable has two parts: a markdown dossier and a CSV with one row per design. Three writing rules apply throughout. The first is about audience: "Write for a reviewer who did not watch you work." The second is about layout: numbers for the controls sit beside numbers for the designs, so the two can be read together. The third is about limits: every section of the dossier ends by saying what it does NOT establish.